Thirty test messages for a Claude-powered gym-membership bot sit in a raw data dump, and the studio manager who must approve them can't make sense of it. The developer needs a layout that she will really read.

For reviewing the inputs of an eval, a graded test set, the `/claude-api build-eval` workflow defaults to a markdown file. It opens with a table of `id`, `tags`, `expected` and the path of any attached file, followed by one section per case with the input text in a fenced block:

````markdown
| id | tags | expected | file |
|---|---|---|---|
| 1 | billing | explains how to pause | |

## 1
```
Can I pause my membership for a month?
```
````

If the manager already looks at prompts and transcripts in a viewer, a notebook or her own markdown convention, the inputs should go there instead, since the aim is that she reads them.